**Briefing: Three Executives on How Their Own Work Changed**

*Context.* Boris Cherny, the creator of Claude Code at Anthropic, hosts a claude.com series called Office Hours with Boris Cherny. He interviews technical leaders about what is changing for their teams, with subjects ranging from building with Claude Code to organization design and the workflows that shift as AI arrives. Three guests also described personal changes.

*Shopify: an old problem solved.* CTO Mikhail Parakhin holds that working with Claude pays off most when it lets someone do what was not possible before. His example was his own: "I came up with a solution to a problem that for seven years I've been trying to solve … I cannot solve it without the model, but the model cannot solve it without me either."

*Spotify: leaving the IDE.* Niklas Gustavsson, Chief Architect and VP of Engineering, said he stopped using an IDE, the integrated development environment in which programmers edit code. "The way that I was working had completely changed," he said. "A change that I had not seen in the 30 years that I've been doing this type of work." His episode reports that a Spotify employee can describe an idea and have Claude build a working prototype in an hour or two.

*DoorDash: a return to shipping.* Co-founder and CTO Andy Fang said: "It wasn't until I was using Claude Code that I was shipping production code again. I had a major comeback." According to his episode, Claude Code runs across the entire company, and all 4,000 DoorDash employees were given access to Cowork. Fang talked about raising AI fluency company-wide to deliver customer value faster.